# Debugging notes: a Claude Opus 5 request with two separate faults

**Goal.** Get answers from `claude-opus-5` through the Claude API with thinking (up-front reasoning) turned off.

**Starting fragment of the JSON request body:**

```json
{
  "model": "claude-opus-5",
  "thinking": {"type": "disabled", "budget_tokens": 2000},
  "output_config": {"effort": "xhigh"}
}
```

**Fault one: a stray field.** `budget_tokens` cannot accompany `"disabled"`. The matching 400 `invalid_request_error` follows the pattern `thinking.{type}.{field}: Extra inputs are not permitted`, which for this body becomes `thinking.disabled.budget_tokens: Extra inputs are not permitted`. The dotted path gives the type first and the offending field second. `display` and `block_binding` cause the same error. An off setting holds only `type`: `{"type": "disabled"}` for Claude Opus 5, or `{"type": "between_tools"}` for Claude Sonnet 5.5, the only model that accepts that value.

**Fault two: the effort level.** `xhigh` with thinking off has its own 400 `invalid_request_error`:

```text
output_config.effort 'xhigh' is not supported when thinking is disabled on this model. Use effort 'high' or below, or enable thinking.
```

Two repairs are available. The first keeps thinking off and lowers effort:

```json
{
  "model": "claude-opus-5",
  "thinking": {"type": "disabled"},
  "output_config": {"effort": "high"}
}
```

The second follows "enable thinking", which in this message means adaptive thinking:

```json
{
  "model": "claude-opus-5",
  "thinking": {"type": "adaptive"},
  "output_config": {"effort": "xhigh"}
}
```

Leaving out `thinking` is the other way to request adaptive thinking.

**Outcome.** The goal was thinking off, so the first repair shipped.